**`programs.efs`**

`programs.efs` gives a Claude API user profile's standing in Enterprise Frontier Safeguards, an Anthropic program. On the beta `BetaUserProfile` object it is `null` unless the platform's attestation for the program is in place on the profile, or the entity that the profile represents has applied to the program. A list of user profiles does not report this program and shows `null` for every profile, so the profile must be retrieved to read it. The `programs` object is present when no user-profiles beta header is sent.